**`environment_variable` credentials: what they fit and where they don't**

`environment_variable` is the Claude Managed Agents vault credential type for any service that authenticates through an environment variable. CLIs, SDKs and direct `curl` calls from the `bash` tool all qualify, provided the client sends the secret verbatim in the request: the sandbox has only a placeholder, which is replaced at egress. Self-hosted sandboxes do not support the type yet. There, a custom tool is the alternative, with your own orchestrator holding the credential and executing the call.